Marcus runs operations for an online shop, and his team will live with whatever the developers choose for order processing. He has read plenty of proposals that list only benefits, and he wants to know where a write-up admits the downsides and the loose ends.

In the Architecture Decision Record (ADR) template used by the `/architecture` skill of Anthropic's Engineering plugin, that place is the Consequences section. It records three things: what becomes easier, what becomes harder, and what the team will need to revisit.

```markdown
## Consequences
- [What becomes easier]
- [What becomes harder]
- [What we'll need to revisit]
```

The second and third lines are the ones Marcus should read closely, since they hold the added difficulty and the questions that will come back later.